Noor is adding a people search to an MCP server for her university department. She has two questions: how the model learns what each argument means, and whether her handler must cope with a page size that the caller left out.

In v2 of the MCP TypeScript SDK, both answers lie in the tool's Zod input schema. Text passed to `.describe()` becomes the argument's JSON Schema `description`, and that is the only documentation the model gets for the argument. A field with `.default()` is optional for the caller and always present in the handler's arguments. These lines come from the mcp-builder skill's Node/TypeScript v2 guide:

```typescript
limit: z.number().int().min(1).max(100).default(20).describe("Maximum number of users to return"),
offset: z.number().int().min(0).default(0).describe("Number of matches to skip, for pagination"),
```

A call that omits both fields still reaches Noor's handler with `limit` equal to 20 and `offset` equal to 0.